**`allowAllClaudeAiMcps` in Claude Code**

`allowAllClaudeAiMcps` lets claude.ai connectors load alongside the servers in `managed-mcp.json`, the administrator's fixed MCP server file. By default, deploying that file suppresses the claude.ai connectors Claude Code fetches itself, even those an administrator configured for the organization in the claude.ai admin console. To bring them back, add this to a managed settings source:

```json
{
  "allowAllClaudeAiMcps": true
}
```